`agent_with_overrides` is the only route to a session whose `model`, `system` or `skills` differ from the agent's values in Claude Managed Agents (beta), and it is available only at create time. In Python:

```python
session = client.beta.sessions.create(
    agent={
        "type": "agent_with_overrides",
        "id": agent.id,
        "model": "claude-opus-5-6",
        "system": None,
    },
    environment_id=environment_id,
)
```

It also accepts `tools` and `mcp_servers`. Those two fields have a second path as well: `sessions.update()` can replace them later, provided that the session is `idle`.